Running payroll, managing workers and filing taxes from Claude are the three tasks named in the tagline of one Claude marketplace entry on claude.com. That entry belongs to Check, which it describes as a US payroll infrastructure platform. The work is carried out via Check, through a server linking Claude with the Check Payroll API.